A design studio's director, Amara, has a call coming up with a firm that has been looking at her website. She wants everything known about that one firm in a single place, along with a view on what to do next.

The Leadfeeder plugin for Claude has a skill for this, `visitor-company-brief`, also called Visitor Company Brief. It produces a deep, structured brief on a single named company from Leadfeeder. The brief covers firmographics (the basic facts describing a business), engagement history, contacts on file, recent intent signals, and a recommended next move. Because the skill works on one named company, Amara gives Claude the firm's name and asks for research on it. Claude then picks the skill. For a ranked view across many visitors, the plugin offers Daily Visitor Brief instead.